**`<explanation>` and `<is_correct>` in the Claude Cookbook RAG judge's reply**

`<explanation>` and `<is_correct>` are the two tags inside the `<content>` block returned by the judge model in the end-to-end evaluation of the Claude Cookbook retrieval augmented generation (RAG) guide, published July 2, 2024. The judge compares a Generated Answer from the RAG pipeline with a reference Correct Answer, writes its reasoning in the first tag and puts `true` or `false` in the second. The recorded run used Claude 3 Haiku to generate and Claude 3.5 Sonnet to judge.

```xml
<content>
<explanation>The Generated Answer is correct. ...</explanation>
<is_correct>true</is_correct>
</content>
```